A surf-forecast site publishes an agent-written summary every six hours. Its developer wants a status light that turns red only when the timetable has actually stopped, and green when it is running again.

A scheduled deployment in Claude Managed Agents runs an agent on a schedule, and two webhooks (beta) drive the light. `deployment.paused` fires when someone pauses the deployment by request, or automatically when a scheduled run fails with an unrecoverable error, such as an archived environment or an archived subagent. `deployment.unpaused` fires when the deployment resumes its schedule.

Recoverable failures, rate limits included, do not pause the deployment, so the light stays green through them. To notice an individual run that created no session, subscribe to `deployment_run.failed` as well. Since `deployment.paused` also covers deliberate pauses, fetch the deployment before paging anyone.